A short task in which the executor model asks for advice once or twice would spend more on writing a cache than it recovers from reading it. A long agent loop is different: at roughly three advisor calls per conversation the costs balance, and further calls improve the result. Call count is therefore what decides whether to set `caching` on the definition of the advisor tool, a beta Claude API feature, to cache the advisor model's transcript.